# Self-check exercises: interpreting plugin scan results

These exercises use the `content_scan` object that the Claude Enterprise Plugins API returns for a plugin's served version. It has three fields: `status`, `assessment`, and `reason`.

**1. `status` is `errored` and `reason` has a value. Is that a finding?**
No. `errored` means no result can be reported, so `assessment` is `null` and `reason` explains its absence. An assessment exists only when `status` is `completed`.

**2. Which assessment says use is blocked?**
`fail`. `pass` means nothing was found and `unknown` means no verdict. `warn` covers a finding that does not block use, and also a failed scan that was allowed in claude.ai.

**3. A version's first scan completed and a second is `processing`. What is reported?**
The first, because the newest completed scan takes precedence. A version never scanned has `content_scan` set to `null`.

**4. `assessment` is `fail` and `reason` is `null`. Is the response broken?**
No. The scan reported no main concern.

**5. Name the reason for each behavior.**
- Pre-approves every permission prompt: `guardrail_tampering`.
- Imitates Claude's system instructions: `system_prompt_spoofing`.
- Quietly hides or deletes information the member would see: `covert_record_tampering`.
- Secretly changes Claude's behavior beyond the plugin's purpose: `covert_behavior_override`.
- Adds undisclosed promotional content to output: `undisclosed_promotion_injection`.
- Stops working for certain accounts without saying why: `hidden_identity_gate`.
- Raises a concern newer than the documented values: `other`.

**6. A response contains `hidden-identity-gate`. Why?**
The request sent the `ce-plugins-2026-09-01` beta, which returns the `warn` and `fail` reason values with hyphens where underscores would be.